**Scheduled workflows and agents in Major**

Major, an enterprise app-building platform powered by Claude, offers a way to hand off repetitive work. Its Claude Marketplace listing says users can turn manual processes into workflows and agents. The listing attributes two properties to the results: they run on a schedule, and they "work the same way every time." That statement about consistency is the listing's description of the product.